**Two setups that sound alike but differ on placeholder secrets**

Using self-hosted sandboxes with the hosted Claude Managed Agents service is one arrangement, and running your own server is another. The hosted guides' remark that placeholder-style secrets don't work with self-hosted sandboxes describes the hosted service, not a server that you run. On your own server, turn on the egress gateway, the proxy that inserts real secret values into requests, and follow the steps in the "Add a credential" guide. Expect additional rules from your server, which refuses violations with `400`. The feature is called an environment variable credential.